Ingrid, a veterinary clinic manager, selects a message from a supplier and the Claude pane in Outlook says "Can't check this email's label". Clicking other received messages gives the same result.

Her organization uses sensitivity label blocking, the Enterprise plan feature that stops Claude from reading content with chosen Microsoft Purview sensitivity labels. In Claude for Outlook, this message means Claude could not read the label or could not load the organization's list of blocked labels.

She should select "Try again" and finish the Microsoft sign-in. If the screen says "This Outlook client doesn't support Microsoft Graph sign-in", she should update Outlook or use Outlook on the web. Otherwise, the next step is asking her admin to check Microsoft Graph consent, which a Microsoft 365 admin grants and which Claude needs in order to check the labels on received email.